The Clinical Trial Initialization Skill in Anthropic's anthropics/healthcare repository names five situations in which Claude should ask clarifying questions about an intervention, the device or drug under study. The intervention description is vague or missing technical details. The intended use could apply to multiple different clinical scenarios. It is unclear what the primary clinical objective should be. The patient population or disease stage is ambiguous. Key information about how the intervention works is missing.